**The `format` keyword in Claude Code's `--json-schema`**

The `format` keyword is allowed in a schema passed to Claude Code's `--json-schema` flag in non-interactive mode. A schema containing the line below is valid and compiles:

```text
"format": "email"
```

Claude Code accepts `format` as an annotation only and doesn't enforce it, so the keyword gives no guarantee that a value matches the named format. Acceptance of the keyword applies from v2.1.205; earlier versions treated any schema using `format` as invalid.